**A user got two notifications for one idle session. I assumed each Claude Managed Agents webhook event is delivered at most once. Is this a bug?**

Duplicates are expected behavior. With Claude Managed Agents webhooks (beta), an endpoint can receive the same event more than once, and your handler has to deduplicate.

Use the top-level `event.id` as the key. It is unique for each event, not for each delivery, so every attempt for the same event carries the same value. The `webhook-id` header holds that value too. Record the IDs you have handled, and when one shows up again, treat it as a retry and discard it. Take care not to use `data.id` for this: that field identifies the resource, such as the session, and not the event.